**So the onboarding buddy in the HR plugin's `/onboarding` skill is meant to be someone other than the new hire's manager?**

Yes. The skill recommends assigning each new hire an onboarding buddy, and its stated reason depends on that separation: "Having a go-to person who isn't their manager makes a huge difference." The plan it generates treats the two roles separately as well. Assigning the buddy is a pre-start checklist item, and the Key Contacts table gives the buddy questions, culture and navigation while the manager provides day-to-day guidance. The `/onboarding` skill belongs to the `human-resources` plugin in Anthropic's GitHub repository anthropics/knowledge-work-plugins.